**Q: I keep seeing "Claude Tag" and "Claude Tag API" mentioned together. Same thing? I just joined the platform team and I'm a bit lost.**

They're related but distinct. Claude Tag is the product your colleagues see: Claude acting as a teammate in Slack. Someone mentions Claude in a channel, and Claude answers in the thread.

The Claude Tag API is the administrative side, a beta available only to Claude Enterprise organizations. It lets your own systems configure those channels and audit their settings, so a person doesn't have to do it by hand. Picture a company where each new project gets a fresh Slack channel and Claude needs different instructions in each one. Your tooling can store those instructions through the API.